**Q: So procedure codes get checked through an MCP connector too, same as the diagnosis codes? I'm looking at the prior auth review skill in anthropics/healthcare.**

They don't. The Prior Authorization Review Skill validates CPT/HCPCS procedure codes by using WebFetch to reach the CMS Fee Schedule on the web. This check is part of Subskill 1, Intake & Assessment. The skill's three MCP connectors handle other data: the NPI MCP verifies providers, the ICD-10 MCP validates diagnosis codes, and the CMS Coverage MCP searches coverage policies.

The WebFetch lookup still follows the skill's transparency requirement, which calls for a notification before and after each call. Users see "Validating procedure codes via CMS Fee Schedule..." beforehand and "CPT/HCPCS codes validated via CMS Fee Schedule - [N] codes checked" afterward.